An org-chart viewer at a shipping-container lessor on Claude Enterprise shows every team name correctly, but each team appears empty because the request for the people inside it is refused. The developer expected one permission to cover both lists.

The Compliance API divides its read scopes by endpoint family, and groups sit in a different family from group members:

| Scope | Endpoint families |
| --- | --- |
| `read:compliance_user_data` | Chats, files, projects, project attachments, sessions, users, group members |
| `read:compliance_org_data` | Organizations, roles, groups, effective organization settings |

The viewer's key carries `read:compliance_org_data`, which explains why groups load. Listing their members requires `read:compliance_user_data`, so showing teams with their people calls on both scopes. Only a Compliance Access Key can carry them, and the primary owner or an organization owner creates that key in claude.ai.